**Proactive Claude Tag in a Slack channel**

Claude Tag can be allowed to be more proactive in any Slack channel a team chooses, reading along and stepping in to help when needed. Anthropic's data team reported in its August 13, 2026 article that in one of its data channels over the previous month, Claude Tag answered more than 75% of the questions people posted. Replies typically came within a minute or two, even without Claude being called.